# How to draft a CIM with the Investment Banking plugin

The Investment Banking plugin in Anthropic's GitHub repository anthropics/financial-services includes a `/cim` command that drafts a Confidential Information Memorandum, abbreviated CIM. These steps cover its use.

**1. Load the plugin.** The plugin's README gives this installation command:

```bash
claude --plugin-dir /path/to/investment-banking
```

Copying the plugin to a project's `.claude-plugin/` directory is the alternative that the README offers.

**2. Run the command with a company name.** The argument is the name of the company that the memorandum is about:

```
/cim [company name]
```

When a name follows the command, Claude is instructed to use that name.

**3. Or run the command without a name.** In that case the command tells Claude to ask the user for two things: the target company and the source materials that are available. A user who types `/cim` alone should be ready to supply both.

**4. Expect Claude to load a skill.** The command directs Claude to load the `cim-builder` skill and to structure a CIM for the specified company. The README lists `cim-builder` among the plugin's Deal Materials skills, where it is described as "Draft Confidential Information Memorandums". The same group contains the `teaser`, `process-letter`, `buyer-list` and `datapack-builder` skills.